`roles/claude.user` is the IAM role to grant to each identity that calls Claude Models on Google Cloud (Anthropic managed), and granting it is part of migrating from Claude Models on Google Cloud (Google managed). Account setup comes before it. You also set the project and workspace ID as environment variables, then install the SDK package that provides the new client, replace the import and client, check model IDs and features, and run a test request. Review rate limits before moving production traffic, and review data retention terms before moving workloads that rely on zero data retention (ZDR).